**Q: I'm thinking about buying a rental and keeping it for a long time. A friend told me the BiggerPockets plugin for Claude only gives a snapshot of the numbers and nothing about later years. Is that so?**

No, it can look further ahead. Alongside headline numbers such as monthly cash flow and total cash needed, the BiggerPockets plugin offers multi-year projections that show how a real estate deal pencils out over a 30-year hold. These projections are optional. Keep in mind that the plugin's deal calculators require BiggerPockets Pro or an active free Pro trial.